# Questions from a security operations team about Security Center

**A colleague mentioned "Security Center". Where is it?**
In claude.ai, open **Organization settings** and choose **Security posture** in the sidebar. The page that opens carries the heading **Security Center**, so both names point to the same place. It measures your organization's Claude settings against the security controls that Anthropic recommends.

**Can it fix a weak setting?**
No. It reports on settings and leaves them as they are.

**What can our tools pull from it?**
Two things, once the Compliance API is enabled: the changes that the page records, and the current result of its controls.

**Does our SIEM need a new data source?**
Possibly not. Changes on the page are delivered as events in the Compliance API Activity Feed. If your security information and event management (SIEM) system already ingests the entire feed, these events are already arriving.

**What are the events good for?**
You can alert on risky changes, normalize them to the Open Cybersecurity Schema Framework (OCSF), and establish who accepted which risk, when they did it, and until when it holds.

**Will an analyst see why someone accepted a risk?**
Not through the API. When a person attests, meaning they record how the organization stands on a control, the page can pose a question and sometimes insists on an answer. That answer becomes the attestation's comment, limited to 2,000 characters. A feed activity never carries the comment and gives no sign that one was written. The endpoint for current results omits comments as well, so an empty-looking event says nothing about whether a reason was given.